**What formats does self-hosted Claude Managed Agents accept for lists, time values and numbers? Can I write `1_000`, or a timeout of just `30`?**

Neither form fits the rules.

An integer is plain digits, with no sign, no leading zero, and no underscore. Write `1000`, not `1_000`, `+1000`, or `01000`.

A duration is a number with a unit attached, such as `30s`, `5m`, or `1h`:

```yaml
server:
  shutdown_delay: 30s
  max_connections: 1000
```

Lists are written differently depending on where you set them. In the server's settings file, use a YAML list. In an environment variable, give the items as one comma-separated string.